A contractor asks Noor, a platform administrator, to let her developers run Claude coding sessions on a server that the contractor's team controls with root access. Noor wants to know what would be within that team's reach.

In Code sessions over SSH with Claude Models on Google Cloud (Anthropic managed), Claude Desktop passes the host the helper script's token, or the token of in-app Google sign-in with default scopes, unless a launcher starts the session. The SSH user or a root user can get that token and can read a credentials file or gcloud sign-in on the host. Commands, hooks and local MCP servers there may be able to use the file too.

A service account key is a long-lived secret, so Noor puts one only on hosts she trusts, readable only by the SSH user. She adds the server to `sshHostAllowlist` only if she trusts it.